`claude-fable-5-1` and `claude-mythos-5-1`, used as the executor (the model that performs the task) with the Claude API's beta advisor tool, each work with exactly four advisor models: `claude-mythos-5-2`, `claude-fable-5-2`, `claude-mythos-5-1` and `claude-fable-5-1`. The advisor is the model the executor consults mid-generation for strategic guidance. Opus, Sonnet and Haiku models are all excluded for Claude Fable 5.1 and Claude Mythos 5.1, as are the earlier Fable 5 and Mythos 5. An excluded advisor produces a `400 invalid_request_error` naming the pair.